An agent built on the Claude API that reads many files or runs many searches accumulates tool output that Claude has already processed and no longer needs. Dropping those results when context exceeds a configured threshold is what the beta context editing strategy `clear_tool_uses_20250919` does. In Python, naming only the type leaves the other options at their defaults:

```python
response = client.beta.messages.create(
    model="claude-opus-5-6",
    max_tokens=4096,
    messages=[{"role": "user", "content": "Search for recent developments in AI"}],
    tools=[{"type": "web_search_20250305", "name": "web_search"}],
    betas=["context-management-2025-06-27"],
    context_management={"edits": [{"type": "clear_tool_uses_20250919"}]},
)
```